The offer letter template in the job-post-builder skill, part of Anthropic's Small Business plugin, carries a legal warning at both its top and its end. It says the template requires review by qualified legal counsel before use in any employment context. The reason it gives is that employment law varies by jurisdiction, and it names compensation ranges, equity terms and at-will provisions as items that differ from place to place and should be reviewed by counsel.